The router's Step 5 multiple-choice question is where an owner using Anthropic's small-business plugin names the source of record, meaning the one connector that supplies single-place figures such as a cash balance or revenue total when two vendors in a category are connected. According to the plugin's connector-neutrality file, the answer sticks for the session, and it can also be stored in the business context.